Two numbers were missing from Priya's slide deck. She was pitching a recipe-substitution feature for a grocery delivery app, with Claude answering through Amazon Bedrock, and a colleague objected that her cost estimate cited only one vendor. Was there a second place to look?

There is, because both companies document what Claude costs on Amazon Bedrock. Anthropic's pricing details appear in its documentation under "Cloud platform pricing". AWS publishes two references of its own: the Amazon Bedrock pricing page at https://aws.amazon.com/bedrock/pricing/ and the Bedrock pricing guide at https://docs.aws.amazon.com/bedrock/latest/userguide/bedrock-pricing.html.

Priya's app calls Claude on Bedrock's `bedrock-runtime` endpoint, which serves the `InvokeModel` and `Converse` APIs. All three references are listed for developers on that endpoint, so her deck can cite Anthropic's coverage next to the two from AWS.